# Case study: a refused save and a reused setup file

A company on Claude Platform stores Sealed Safety Data in its own Amazon S3 bucket through Enterprise Frontier Safeguards (EFS), which is in beta. An administrator selects that bucket under **Safety Case and Transcript storage** on the workspace's Data retention page and saves. On every such save, Anthropic checks that the bucket is set up for Transcripts and Safety Cases. It refuses this one, so the whole save stops.

The administrator opens IAM and finds roles with fixed names, including `anthropic-efs-ingest`. Such a bucket can't receive these files, whereas one whose role names start with `anthropic-efs-<RoleDigest>-` can. The team needs a new bucket, selected under both **Safety Case and Transcript storage** and **Sealed Safety Data storage**.

An engineer builds the new bucket from an earlier Terraform setup file. **Test setup** fails: the first message begins "Anthropic could not assume the verify role", and the others say that a role "must have the setup template's trust policy". This bucket has never passed the test and its roles have fixed names. Anthropic doesn't accept a new bucket like that, and altering the roles wouldn't help.

The recovery runs in order:

1. Delete the failed storage destination, the bucket's entry in the Claude Console.
2. Start again with **Connect storage**, enter a new bucket name, and use the file or values from the dialog. Work in a new Terraform folder, and don't apply in the earlier one.
3. Remove the earlier roles only if no other bucket uses them, and then delete the unused bucket.